**The user unlinked us on claude.ai a few minutes ago, yet their ID token is still valid. Would it have died faster if we'd done the unlinking?**

No, the outcome is identical whether you or the user ends the sign-in connection (the lasting link between your app and their Claude account). Unlinking doesn't invalidate the ID token.

| Token | Once the connection ends |
| --- | --- |
| Refresh token | Stops working at once |
| Access token | Stops working within a few minutes |
| ID token | Remains valid until it expires, 10 minutes after issue |

Only the refresh token is cut off immediately, so a valid ID token doesn't show that the link still exists. Signing in with Claude is in beta, and this behavior can change.